**Q: I budgeted $10 per 1,000 page fetches, same as search. Is that right for having Claude pull in a URL?**

That overestimates it. The $10 USD per 1,000 rate belongs to the web search tool. The web fetch tool, which retrieves content such as webpages and PDFs, has no additional charge on the Claude API. What you pay is the standard token cost of the fetched content that ends up in your conversation context, at the prices of the Claude model you are using. Replace the per-fetch line in your budget with a token estimate: an average 10 kB webpage comes to roughly 2,500 tokens, so document size is what drives the cost.